**Q: Okay, I've downloaded 14 days of daily cost rows for our Claude Enterprise members. Honestly, I'm not sure what math turns that into "this person's spending jumped." Help?**

Two sums and a comparison will do it. Group the Usage and Cost Analytics API rows by `group.actor.user_id`. For each member, add up the most recent 7 days, then add up the 7 days before those. Flag anyone whose recent week exceeds the prior week by a multiple that you choose, for example three. Keep in mind that cost for recent days can still change.

For each flagged member, you can adjust the cap through the Spend Limits API with `POST /v1/organizations/spend_limits`, which needs the `write:spend_limits` scope, or you can contact the person and ask what changed.